**Q: A colleague mentioned something called PineSMITH for keeping tabs on Claude. Who makes it, and what does it show?**

PineSMITH is a product from ForceAI Security. It integrates with the Claude Compliance API, the interface that lets security and compliance platforms monitor Claude activity, to provide enterprise visibility into Claude activity, users, chats, files, projects, governance events, and audit-ready compliance data.

The Compliance API is available to Claude Enterprise plans and Claude Platform customers, though conversation content (prompts and model responses) isn't available through it for Claude Platform. Claude Enterprise customers set up in two steps: the Primary Owner enables the API and an access key is created, then the instance is connected to the platform using the ForceAI Security setup guide.